A startup founder reads that Anthropic's strongest security-capable models are restricted to a few partners and asks whether anything of the same class is meant for ordinary use. Anthropic's cybersecurity solutions page names one: Claude Fable 5. Anthropic calls it "our Mythos-class model safe for general use through additional safeguards."

The label "Mythos-class" ties Claude Fable 5 to Claude Mythos Preview and Claude Mythos 5, the models that Anthropic describes as having significantly stronger cybersecurity capabilities, especially in exploit reasoning. Anthropic limits initial access to those two models to a small number of partners through Project Glasswing, because that capability carries the greatest potential for misuse in security. Claude Fable 5 is handled differently: in Anthropic's description, the additional safeguards are what make it safe for general use.